Choosing where a rail-trip itinerary agent should send its model calls, a developer fills in a comparison table and stalls at the column headed "whose terms?"

For self-hosted Claude Managed Agents, the inference provider (the service that answers the server's model calls) determines the terms and retention for those calls:

| Inference provider | What applies |
| --- | --- |
| Claude API (the default) | Your organization's data retention agreement and settings with Anthropic |
| Amazon Bedrock, or Claude Models on Google Cloud (Google managed) | Your agreement with that cloud provider, including its data retention terms |
| Microsoft Foundry, under both hosting options | Anthropic's data use terms for the calls, plus Microsoft's terms for your use of Foundry |

The table needs a footnote. Some models have their own data retention requirement, which applies wherever they're offered, so switching providers doesn't remove it.